# Worked example: token usage of Claude Managed Agents sessions

A team running Claude Managed Agents wants to see where one agent's tokens go. The Claude API's beta endpoint `GET /v1/organizations/analytics/usage` answers this with an Admin API key or a key with the `read:analytics` scope, provided the organization does not have HIPAA readiness enabled.

Three filters are specific to Managed Agents. `agent_ids[]` keeps sessions of the named agents, `deployment_ids[]` keeps sessions that the named deployments started, and `environment_ids[]` keeps sessions that ran in the named environments. Their matching breakdowns are `group_by[]=agent_id`, `deployment_id` and `environment_id`.

The team filters to one agent and to the larger context-window pricing tier:

```
GET /v1/organizations/analytics/usage
  ?starting_at=2026-03-01T00:00:00Z
  &ending_at=2026-03-15T00:00:00Z
  &agent_ids[]=<agent ID>
  &context_windows[]=200k-1M
  &group_by[]=deployment_id
  &group_by[]=environment_id
  &group_by[]=model
  &group_by[]=inference_geo
```

`context_windows[]` accepts `0-200k` and `200k-1M`. To restrict by inference region as well, the team would add `inference_geos[]` with `global`, `us` or `not_available`, the last of which matches rows whose region is unset. Each of these array filters holds up to 100 items.

The request uses four of the 5 dimensions that `group_by[]` allows, so one more fits. The remaining choices are `actor`, `actor_type`, `agent_id`, `api_key_id`, `claude_project_id`, `claude_tag_category`, `claude_tag_user_id`, `context_window`, `organization_id`, `product`, `rbac_group_id`, `service_tier`, `session_id`, `slack_channel_id`, `speed`, `user_profile_id` and `workspace_id`. The team picks `session_id` to see usage session by session, which reaches the limit.